# Worked example: a code change that Claude Desktop did not pick up

Priya maintains a local Model Context Protocol (MCP) server and tests it in Claude Desktop on macOS. She edits the text that one tool returns, closes the Claude Desktop window, opens it again, and gets the old text back.

**The cause.** After a change to server code, the MCP client needs a restart. For Claude Desktop, that means quitting the app fully and reopening it. Closing the window does not count. Had Priya edited the client's configuration, that change would have required a client restart as well.

**The retest.** Before relaunching, she starts watching the MCP log files in a terminal:

```bash
tail -n 20 -F ~/Library/Logs/Claude/mcp*.log
```

A teammate on Linux would run:

```bash
tail -n 20 -F ~/.config/Claude/logs/mcp*.log
```

On Windows, the PowerShell command is:

```powershell
type "$env:AppData\Claude\logs\mcp*.log"
```

Priya quits Claude Desktop fully and opens it again. These logs capture server connection events and message exchanges, along with configuration issues and runtime errors, so she can look for her server connecting and for any error that her edit introduced. To check the server's status in the app, she clicks the plus icon in the chat input and finds it under **Connectors** or **Plugins**.

**The next ten edits.** She moves them to the MCP Inspector, the interactive testing UI for MCP servers, which is the tool for quick iteration during development.